**Harmless differences between two tool lists**

A diff of consecutive Claude Fable 5.1 requests shows that the tools came out in another sequence and that one tool nothing has referenced so far is present. The new sequence does not threaten earlier thinking blocks on the Claude API, since reordering is fine under the preserved-thinking prefix check. The unreferenced tool is also safe, provided it is marked `defer_loading: true`. Once something references it, that deferred tool joins the comparison.